**Claude in Chrome tool changes of November 6, 2026**

Listing or starting shortcuts saved in the Claude in Chrome extension stopped being available through Claude Code's built-in tools in version 2.1.319, which took out `shortcuts_list` and `shortcuts_execute`. That version, released November 6, 2026, also let more output remain in the conversation: a result of 60,000 characters or fewer was no longer written to a file when it came from `javascript_tool`.